Rather than asking migration agents to avoid certain commands while they work in loops, a team can block those commands in configuration. Two adaptations are expected. First, the listed build and test commands should be replaced with those of the language being targeted. Second, rules should be removed or adjusted whenever a phase requires the human or the build daemon to have the commands again. This is how the Claude Code Migration Kit treats its deny list, summing up the approach as banned "by configuration, not by asking nicely."